**Where a skill's identity and instructions are written**

To use a skill, an AI agent needs to know what the skill is called, what it is for and how to carry out its task. The open Agent Skills format covers the first two needs with the metadata fields `name` and `description`, which are the minimum metadata a skill provides. Written instructions cover the third. Both the metadata and the task instructions live together in one file, `SKILL.md`.